**Thinking off plus per-message effort in one Claude conversation: safe to plan on?**

Don't assume so. Per-message effort is the Claude API form that changes effort (how many tokens the model spends) for particular turns of a conversation while keeping the cached prefix intact. The settings that turn thinking off, or turn off only up-front thinking, may not combine with it. Anthropic's page on per-message effort says which combinations are allowed, so read it for the model you call. If your latency design depends on raising effort for hard turns while thinking is disabled, confirm that pairing is permitted before building around it.